Single sign-on (SSO) is one of the recommended hardening steps for organizations running MCP tunnels on Claude Platform, which are in research preview. Its value comes from where administration happens: tunnels, federation rules and service accounts are all managed in the Claude Console. With SSO enabled for the organization, the session controls of its identity provider are enforced on the admins who are able to change those three kinds of resources.